A limit reset, on the Claude Ultra plan, resets a subscriber's weekly usage limits back to full. It can be used only by a subscriber who has one. Ultra's weekly limits are a usage limit that applies across all models and a separate weekly limit for Fable.